Broken sign-in and failing token refresh in Claude Code can come from a routine ingress rule. Rewrites that send HTTP traffic to HTTPS, or that redirect clients to a canonical hostname, cause this when they apply to certain gateway requests, because Claude Code won't follow a redirect on them. The requests to exempt from any redirect at the load balancer or ingress are those bound for the device-authorization and token endpoints of the Claude apps gateway.